`transcript_read_server_busy` is the error code, returned in `error.details.error_code`, that identifies the Compliance API's "Server busy reading large transcripts" response from the local session messages endpoint. The response uses status 429 and type `rate_limit_error`, exactly as real rate-limit responses do, so the code is what sets it apart. Avoid matching on the message text, which might be reworded.